The tax-season-organizer skill in Anthropic's Small Business plugin separates two profit figures. YTD (year-to-date) net profit is what the books show from January 1 through the end of the last completed quarter, and it is a fact. Annualized net profit is that amount projected across the full year, and it is only ever an estimate:

```
annualized_net = YTD_net ÷ months_elapsed × 12
```

The skill warns that mixing them up is the easiest way to hand an owner a wrong figure, and tells Claude to show both, always labeled.